**How is each tool's policy decided when I send a toolset? I'd like the rules before I write update code.**

For Claude Managed Agents on Amazon Bedrock (beta), the content of your request settles it. Each per-tool entry in the toolset's `configs` (C#, Go: `Configs`) ends up in one of three states:

- **Sent without a policy:** the entry is saved with whatever policy the toolset has in that same request.
- **Read and sent back:** the entry retains its policy, even when the request changes the toolset's policy.
- **Not sent:** the entry is dropped, and its tool falls under the toolset's settings, including whether the tool is enabled.

Wherever an entry has a policy, that policy overrides the toolset's. For an MCP tool, the entry applies only when it carries the tool's exact name.